An `at capacity` line, or a missing `relay authenticated` line, is a reason to halt when you are moving a Claude Enterprise MCP tunnel to a second Docker Compose project without a gap in service. Both are checked in the log that this command prints, where `NEW` holds the name of the second project:

```bash
docker compose -p "${NEW:?}" up -d && sleep 5 && docker compose -p "$NEW" logs tunnel-client
```

Run it in the same shell that started the new proxy, and only after that proxy logged `mcp-proxy listening`. The step that this command and its log check make up is "Start the new tunnel client".